A credit analyst receives a borrower's workbook in which one tab seems to be in thousands and another in millions. She also needs to see quickly whether the borrower is near its loan limits.

The 3-statement-model skill, in the model-builder plugin of Anthropic's financial-services repository, has a check category for each problem.

Currency consistency requires three things. The currency is identified and documented in Assumptions, all tabs use a consistent currency symbol and scale, and the units row matches the model currency. Her mismatched tabs would fail on scale.

Credit metric thresholds are the second category. Metrics are flagged Green, Yellow or Red based on covenant thresholds, the limits set in the loan terms, and the check includes a summary of any red flags.